A first Terraform plan that lists something to destroy is the signal to stop instead of typing `yes` when you create an Amazon S3 bucket for Sealed Safety Data. Reviewing the plan remains necessary on each subsequent apply. The file itself should stay unedited, and the commands that apply it arrive prefilled. They belong to customer-owned storage in Enterprise Frontier Safeguards (beta), and you get them from the **Connect storage** dialog in the Claude Console.